Ingrid maintains a class-attendance tool for a language school. She needs Zoom's event notifications to reach the server on her laptop, and she would like to know what else can open that path besides ngrok.

The Zoom plugin's testing guide in Anthropic's knowledge-work-plugins repository recommends ngrok, but it lists two alternatives for exposing a local webhook server. The first is Cloudflare Tunnel, installed with `brew` and started with the local server's base URL:

```bash
brew install cloudflare/cloudflare/cloudflared

LOCAL_WEBHOOK_BASE_URL="http://YOUR_DEV_HOST:3000"
cloudflared tunnel --url "$LOCAL_WEBHOOK_BASE_URL"
```

`YOUR_DEV_HOST` is a placeholder for her own development host. The second is localtunnel, installed from npm and started with a port number:

```bash
npm install -g localtunnel
lt --port 3000
```

Both examples assume a server on port 3000. Ingrid already works with npm every day, so she picks localtunnel.